An agent built for older models may carry outdated harness code: loop limits, sub-agents, context management, injected reminders or session-start code. Since December 3, 2026 (Claude Code 2.1.335), such code can be located, with fixes proposed in a diff, by running `/claude-api harness-audit`.

Prompt wording is handled by a separate command. Broad ask-first rules, instructions to always delegate and lines like "treat earlier answers as done" started being flagged in that release, while needed stop-early guidance was preserved, by the improved `/claude-api prompt-audit`.